**Generating different case types with Claude**

Claude can generate practice consulting cases of several types, including profitability cases, market entry cases, growth strategy cases, and pricing cases. Working across these types exposes a learner to different patterns and frameworks, and that variety enhances learning. A candidate who has just finished a profitability case, for example, can ask Claude for a market entry case next.